**`apiKeyHelper` for per-machine gateway keys**

`apiKeyHelper` is a Claude Code setting that names a command to run to fetch the key for an LLM gateway. An administrator distributes a single command in the managed settings file:

```json
{
  "env": {
    "ANTHROPIC_BASE_URL": "https://llm-gateway.example.com"
  },
  "apiKeyHelper": "/usr/local/bin/get-gateway-key"
}
```

The command authenticates to the organization's secrets store as the local developer, so each machine receives its own key although the file is the same everywhere. The alternative is to deliver keys through the existing secrets process and have developers set `ANTHROPIC_AUTH_TOKEN` themselves.